A backend engineer at a small health-tech company has been asked to prototype a service that exposes patient records, lab results and prescriptions in the standard format that hospital systems exchange. One aid for this is the fhir-developer-skill, a FHIR API development guide at `plugins/healthcare/skills/fhir-developer/SKILL.md` in Anthropic's GitHub repository anthropics/healthcare. It is meant for creating FHIR REST endpoints (Patient, Observation, Encounter, Condition, MedicationRequest), validating resources with proper HTTP status codes and error responses, implementing SMART on FHIR authorization and OAuth scopes, and working with Bundles, transactions, batch operations or search pagination.

The skill ships in the Claude for Healthcare plugin:

```
/plugin marketplace add anthropics/healthcare
/plugin install healthcare@healthcare
```

The plugin is experimental and provided as-is for evaluation against test/sandbox systems. It is not validated for clinical use and is not a medical device, so the engineer should try it against a test system.